# Reading an event trace: a summary arrives in one piece

Streaming a Claude Messages API request with threshold compaction enabled (a beta feature, `compact-2026-01-12`, edit type `compact_20260112`) can produce two kinds of content block in one response. Compaction replaces older context with a summary when input tokens reach a trigger, 150,000 by default. Once triggered, it puts a `compaction` block first in the assistant response, and if the request doesn't pause, ordinary blocks such as `text` come after it.

The order of events for such a response looks like this:

1. `content_block_start`, with a block of type `compaction`
2. `content_block_delta`, of type `compaction_delta`, carrying the entire summary
3. `content_block_stop`
4. `content_block_start`, with a block of type `text`
5. `content_block_delta` events of type `text_delta`

Step 2 happens exactly once. The summary has no intermediate streaming, so a handler never needs to stitch fragments of it together.

A Python SDK handler tells the two apart by type, and it reads a different field for each:

```python
with client.beta.messages.stream(
    betas=["compact-2026-01-12"],
    model="claude-opus-5-6",
    max_tokens=16000,
    messages=messages,
    context_management={"edits": [{"type": "compact_20260112"}]},
) as stream:
    for event in stream:
        if event.type == "content_block_start":
            if event.content_block.type == "compaction":
                print("Compaction started...")
        elif event.type == "content_block_delta":
            delta = event.delta
            if delta.type == "compaction_delta":
                print(f"Compaction complete: {len(delta.content or '')} chars")
            elif delta.type == "text_delta":
                print(delta.text, end="", flush=True)
```

The summary lives in `delta.content`, while reply text lives in `delta.text`. Writing `delta.content or ''` keeps `len` working when the value is empty. The assembled block has the shape `{"type": "compaction", "content": "Summary of the conversation: ..."}`. The handler prints only its length, because a summary can include confidential values and shouldn't be shown to end users.